A data-migration agent runs for hundreds of turns, so its developer trims old reasoning and old tool results from the history. The bill for the consulting model rises even though its caching is switched on.

Two Claude API features interact here. Context editing removes earlier content from a conversation. The advisor tool (beta, type `advisor_20260301`, header `advisor-tool-2026-03-01`) lets an executor model consult a stronger advisor model, whose transcript can be cached through the tool's `caching` setting.

With `clear_thinking`, any `keep` value other than `"all"` shifts the advisor's quoted transcript each turn, which causes advisor-side cache misses. Only cost suffers; advice quality stays the same. Setting `keep: "all"` keeps the advisor cache stable.

The trimming of tool results needs attention too, because `clear_tool_uses` is not fully compatible with advisor tool blocks.